A nonprofit's grant report needs a worst-case price per conversation for its disaster-preparedness chatbot, which runs on `claude-sonnet-5-6`. The developer wants refused requests retried on another model, but she can't state a ceiling without knowing which models might run.

Server-side fallback, a beta feature of the Claude API with the header `server-side-fallback-2026-07-01`, bills each attempt at the rates of the model that ran it and charges nothing extra. The set of possible prices is therefore the set of possible models. Giving the `fallbacks` field a list of named models tells her in advance which prices can apply, so the report can cite those rates alongside the rates of `claude-sonnet-5-6`.

The trade-off is maintenance: once she names the models, she keeps that list current herself. To tighten the estimate further, she can set `max_tokens` on an entry to limit what that fallback model writes.